**Asking Claude about a screenshot or photo**

A user reports a bug by attaching a screenshot, and the developer wants Claude to work out what it shows. Sending the image to Claude is enough to make it part of the task, since Claude can both read an image and analyze it. On Claude Platform this capability is called vision, and it applies to images that the developer sends.